**Questions an Owner asks before checking MCP tunnels in Claude Enterprise**

*When is the check run?* The check of an MCP tunnel's certificates and tokens belongs to the response to a compromised tunnel, and you run it when another step of that response sends you to it. The archiving step is one example: if only an Owner's account could be compromised, you check first and archive only a tunnel with an unknown certificate or token.

*Is one suspicious tunnel enough to look at?* No. The check covers each active tunnel.

*What comes before it?* If an Owner's account could be compromised, secure that account and only then begin.

*Can the Owner do it alone?* The work takes two people. The engineer who runs the tunnel stack writes down the certificate authorities (CAs) that should be present and hands over that list. The Owner (or Primary Owner) holds it against **Certificates** on the tunnel's page and examines each token.

*What makes an entry unknown?* Two conditions hold together: no cluster or host uses the certificate or token, and no Owner recognizes it.

*What happens to an unknown entry?* The Owner revokes it, with one exception. If a running proxy might still serve an extra CA, such as one left by an unfinished replacement, and its fingerprint was never recorded, the Owner revokes no certificate on that tunnel. Revoked or not, an unknown certificate or token means following the response to a compromised MCP tunnel.

*Where do we go afterward?* Return to the step that called for the check and continue from there. A tunnel that failed the check is not checked a second time.